An evaluation can be swayed by the implementation choices of the agent that did the work. To avoid this, Claude Managed Agents (beta) checks an outcome's artifact against its rubric in a context window apart from the main agent's. The component doing the checking is called the grader, and defining an outcome (a session's target result) is enough for the harness to provision one automatically.